**`inferenceVertexRegion` and `inferenceVertexBaseUrl` with the Anthropic-managed provider**

`inferenceVertexRegion` and `inferenceVertexBaseUrl` don't change where Claude Desktop on 3P sends requests for Claude Models on Google Cloud (Anthropic managed), the Claude API operated by Anthropic and billed through Google Cloud. Even with either key set, the app directs this provider's requests to the `global` location at `claude.googleapis.com`. To select a region for inference, use Google Cloud's Agent Platform (formerly Vertex AI), a separate provider that Google manages.